**Selective masking on a multi-step form**

Masking can be applied field by field, so that a support agent sees some answers and not others. In one example, annual income and employer name stay visible, whereas the bank account number and routing number on the same step are hidden, as are the SSN and date of birth on the identification step. A short note beside each hidden input tells the customer so:

```html
<input name="routingNumber" class="pii-mask" placeholder="Routing Number">
<small>🔒 This field is hidden from support agents</small>
```

This example is the four-step loan application in Form Completion Assistant with Co-Browsing, a guide in the Zoom plugin of Anthropic's knowledge-work-plugins repository.